Reviewing a plan for a scheduling feature, a staff engineer taps a row in the call tree and wishes it would take her straight to the write-up of that piece of code. The plan's author wants to connect the two.

With the html-plan plugin, the connection is the `at="path:line"` attribute on a level-3 `doc-claim`. Level 3 is the layer of the claim tree that answers "Where?" and shows the code. Rows in a call tree end with `@ path:line`, and a tap on the row with the same location opens that claim. For this row:

```
+   <**SendLaterMenu**/>   @ web/src/composer/SendLaterMenu.tsx:12
```

the matching claim carries `at="web/src/composer/SendLaterMenu.tsx:12"`. The author may also skip writing a claim sentence: when such a claim has no `<p>`, the file name becomes the claim.